Threshold compaction and on-demand compaction in the Claude API place their summary blocks in opposite positions. With threshold compaction, the block follows the messages it summarizes, and the API drops those messages for you. With on-demand compaction (beta `compact-2026-09-04`, requested with `"compaction": {"type": "summarize"}`), the block goes first in `messages`, and the application itself removes exactly the messages that were summarized.